**Fetching one memory history entry from the shell**

With an API key in `ANTHROPIC_API_KEY`, a `memstore_...` ID in `MEMORY_STORE_ID`, and a `memver_...` ID in `MEMORY_VERSION_ID`, you can read a single recorded change to a memory from the command line:

```bash
curl https://api.anthropic.com/v1/memory_stores/$MEMORY_STORE_ID/memory_versions/$MEMORY_VERSION_ID \
    -H 'anthropic-version: 2026-10-21' \
    -H 'anthropic-beta: agent-memory-2026-07-22' \
    -H "Authorization: Bearer $ANTHROPIC_API_KEY"
```

The key goes in the `Authorization` header after the word `Bearer`. This GET request calls Retrieve a Memory Version, a beta endpoint of the Claude API.